**Is it safe to run a self-hosted Managed Agents worker on my laptop?**

*I've got the Claude Managed Agents quickstart stack on my everyday laptop and thought I'd start a worker right beside it to play around. Any risk there?*

Yes. The agent gets an unrestricted shell that runs as you, so its commands can read everything you can. On the machine running the quickstart stack, that reach includes the keys in `.env`. Prefer a disposable machine for a local experiment.

More generally, follow two rules with a self-hosted Claude Managed Agents server. Keep the server API key off the machines that run workers, and run workers in a container or VM that holds nothing you need to protect.